A fitness-coaching bot has to know how many workouts remain in the user's week, a number that changes as the chat goes on. Where should that note sit in a Claude API request?

Append it to the end of the newest user turn, after the last cache breakpoint, the marker that ends the part of the prompt being cached. Everything before it then stays identical and prompt caching can read it back.

Anthropic compared both placements on August 18, 2026, using Claude Sonnet 5, the 5-minute cache, a 25-token status line, and three runs per arm of a 20-issue triage job. At the end of the newest user turn, a run cost $0.59 USD. At the front of the system prompt it cost $4.24 USD and read nothing from the cache. A later re-run of the same configuration gave $0.61 USD and $4.28 USD.